"How do I hand it the actual job?" asks the developer of a podcast-hosting service. Her Java backend has already started a Claude Managed Agents session, which is one run of a stored agent in an environment, and she wants it to draft show notes.

A user message reaches the session as an event. The Java SDK call is `client.beta().sessions().events().send(...)`, in the beta namespace, and it takes two arguments in a fixed order: the session ID from `session.id()`, then an `EventSendParams` object holding the event.

```java
var params = EventSendParams.builder()
    .addEvent(BetaManagedAgentsUserMessageEventParams.builder()
        .addTextContent("Draft show notes from the episode transcript")
        .build())
    .build();

client.beta().sessions().events().send(session.id(), params);
```

If she wants to watch the reply arrive, she opens the session's event stream with `client.beta().sessions().events().streamStreaming(session.id())` before this call. That stream carries only events that occur after it opens.